**How to ask about a specific case with the SuperLawyer plugin in Claude**

This guide follows the capabilities that the Claude marketplace listing describes for SuperLawyer, the Korean law plugin built by Law&Company.

1. **Have a SuperLawyer account.** The listing states that an account is required, so it has to be in place before the plugin can be used.

2. **Add the plugin.** The SuperLawyer page in the Claude marketplace has an "Add to Claude" link, which opens in a new tab.

3. **List your cases.** The SuperLawyer MCP server, which supplies the plugin's features inside a Claude conversation, lets you list the cases in your workspace. The purpose of that list is to let you pick the case that you want to ask about.

4. **Ask about the case's documents.** The server supports analysis over documents held in your case knowledge bases, the per-case stores of documents. Case records, documentary evidence and briefs are the kinds of documents that the listing names as examples.

The marketplace listing names three tools for the plugin:

```
ask_superlawyer
ask_with_matter
list_matters
```

The listing presents these tools by name only, under a "Tools" heading. Its prose describes what the server does as a whole: answering Korean law questions, analyzing case documents and browsing cases. Steps 3 and 4 above correspond to the last two of those functions.